**When to override effort**

Someone whose domain or type of work gives them a strong preference for thoroughness, or for speed, has a reason to move Claude Code's effort setting away from its default. That choice is best made once, as a general preference, and not revisited for each task. For most tasks, Anthropic recommends leaving it alone: at the model's default effort level, Claude spends tokens roughly as most people would want for a task. Lydia Hallie of the Claude Code team (July 7, 2026) describes the effort setting as a manual override that scales how hard and long Claude works.